Under **Channel only**, a value of Claude Tag's **How should Claude work in channels with guests** setting, two sets of instructions stay in force while a guest is present: the Slack channel's own instructions, and those in any bundle attached directly to the channel. Claude follows them in replies that guests can read and respond to. Admins should treat both sets as visible to everyone in the channel, guests included. **Channel only** takes effect where the **New** Claude Tag version answers.